The support manager at a bicycle retailer wants a dashboard that follows each customer call from the first ring onward, including recordings and voicemails. Her engineer needs to know what notifications the embedded phone will produce.

According to the Smart Embed Event Contract, a reference in the phone skill of the Zoom plugin for Claude, Zoom Smart Embed emits seven call-related event types:

```
zp-call-ringing-event
zp-call-connected-event
zp-call-ended-event
zp-call-log-completed-event
zp-call-recording-completed-event
zp-call-voicemail-received-event
zp-ai-call-summary-event
```

By their names, the first three cover ringing, connecting and ending, and the remaining four concern the call log, the recording, a received voicemail and an AI call summary. The engineer can give each type its own handler and decide with the manager which ones feed the dashboard. These seven belong to the contract's list of 12 core emitted event types.